Keoni teaches film editing and shows clips from his screen. He asks the developer of his school's Windows app for two checkboxes, one to include computer sound and one to tune the share for video, and he wonders what data describes the pointer's position.

The Zoom Video SDK for Windows has a struct for each request, documented in the Zoom plugin's Windows API reference:

```cpp
struct ZoomVideoSDKShareOption {
    bool isWithDeviceAudio;
    bool isOptimizeForSharedVideo;
};

struct ZoomVideoSDKShareCursorData {
    int x;
    int y;
    // Cursor information
};
```

The two checkboxes correspond to the booleans `isWithDeviceAudio` and `isOptimizeForSharedVideo` in `ZoomVideoSDKShareOption`. Cursor information is carried by `ZoomVideoSDKShareCursorData`, which includes integer `x` and `y` fields; the reference names only those two and marks the rest with a comment.